**Worked example: the Finance Email Labeler**

The email-agent demo in the anthropics/claude-agent-sdk-demos repository includes a TypeScript listener (a file that responds to email events) at `agent/custom_scripts/listeners/finance-email-labeler.ts`. Its exported `handler` receives the message and a `ListenerContext`, and it shows two ways to recognize finance mail.

```typescript
export async function handler(email: Email, context: ListenerContext) {
  // Option 1: Simple heuristics (current implementation)
  const hasFinanceKeywords = checkKeywords(email);
  if (hasFinanceKeywords) {
    await context.addLabel(email.messageId, "Finance");
  }

  // Option 2: AI-powered (when callAgent is implemented)
  const analysis = await context.callAgent({
    prompt: `Analyze this email and determine if it's finance-related:
             From: ${email.from}
             Subject: ${email.subject}
             Body: ${email.body}`,
    schema: {
      type: "object",
      properties: {
        isFinance: { type: "boolean" },
        category: { type: "string", enum: ["invoice", "payment", "statement"] },
        confidence: { type: "number" }
      }
    }
  });

  if (analysis.isFinance && analysis.confidence > 0.8) {
    await context.addLabel(email.messageId, "Finance");
    await context.addLabel(email.messageId, analysis.category);
  }
}
```

Option 1 is the current implementation: a keyword check followed by one label. Option 2 is marked as applying once `callAgent` is implemented, and it hands the judgment to a Claude subagent.

The method `callAgent<T>(options)` accepts a `prompt` string, a `schema` of type JSONSchema and an optional `model`, and it returns `Promise<T>`. This call omits `model`, whose allowed values are `"opus"`, `"sonnet"` and `"haiku"`.

Suppose the subagent answers with `isFinance` true, `category` `"invoice"` and `confidence` 0.95. Both parts of the condition hold, so the message gets the labels "Finance" and "invoice". With `confidence` at exactly 0.8, option 2 adds nothing, because the comparison is strictly greater than. An answer with `isFinance` false also adds no label from option 2, whatever the confidence is.